Ingrid coaches junior analysts at an insurance brokerage and keeps seeing three weaknesses: slow queries, conclusions drawn from tables nobody inspected first, and charts of the wrong type. She wants to know whether Claude's analytics add-on addresses those areas.

Three skills (packaged areas of expertise) in Anthropic's Data Analyst plugin, from anthropics/knowledge-work-plugins, line up with her list. The `sql-queries` skill covers SQL best practices across dialects, common patterns and performance optimization, which speaks to slow queries. The `data-exploration` skill covers data profiling, quality assessment and pattern discovery, the inspection step her juniors skip. The `data-visualization` skill covers chart selection, Python visualization code patterns and design principles, so it deals both with which chart to use and with the Python code that draws it.